Amazon Bedrock treats `computer_20251124`, the earlier beta tool for computer use (desktop control through screenshots, mouse and keyboard), differently depending on the model. Bedrock still accepts it for Claude Opus 5.5, Claude Sonnet 5.5, Claude Fable 5.2 and Claude Mythos 5.2. That allowance stops at Claude Opus 5.6 and Claude Sonnet 5.6: with either of those models the earlier computer use tools return a 400, and Bedrock is no exception. Requests to them need the computer toolset, `computer_toolset_20260801`.